Five roommates share a chore-planning chat, and the app labels each person's message with the `name` field so that the model can tell Priya from Tom. The developer plans to evaluate Claude with the same OpenAI SDK code and expects the labels to carry over.

They will not, because Anthropic's OpenAI SDK compatibility layer ignores the message-level `name` on `user` messages. It also ignores `name` on `developer`, `system` and `tool` messages. Since `content` on a `user` message is fully supported, the speaker can be written there, as in `{"role": "user", "content": "Priya: I did the dishes."}`. One role needs care during any cleanup. Messages with the `function` role must still include `name`: the field is required there, even though its value is ignored. The developer should leave it on those messages and not rely on it anywhere to pass information to Claude.